Usage analytics is provided for Claude's Team and Enterprise plans. The Help Center documents it in an article titled "Usage analytics for Team and Enterprise plans." Claude Academy lists that article among the references on its "Set up and govern Claude" page, the collection of admin resources for rolling Claude out to an organization, next to articles on audit logs and Enterprise billing.